Roughly 125,000 tokens is what a 500 kB research paper PDF uses when Claude retrieves it from a URL. A large documentation page of 100 kB comes to around 25,000 tokens, and an average 10 kB webpage to around 2,500. These are typical usage examples for Claude's `web_fetch` tool, and they give a starting point for choosing its `max_content_tokens` limit.